**My nightly job fetches Access Transparency events with `created_at.gte` set to the last run's end time. A later manual query found an event the job missed. What happened?**

The event was probably indexed late. `anthropic_access` and `cmek_preserve` events usually show up on the Compliance API Activity Feed shortly after their `created_at`, the time Anthropic recorded them. They don't follow the feed's usual 1-minute indexing lag, however, and one can become visible up to 2 business days after `created_at`. If your job had already moved past that window, it never saw the event.

Overlap consecutive windows by at least 2 business days for these two types: set `created_at.gte` that far before the previous window's end. Repeated events can be recognized by their unique `id`.